A declared boundary is a moment when a Claude API harness may re-render `system` and `tools` without breaking preserved thinking, and only three exist: a new conversation, a user-invoked reset, and a request after compaction that sends no thinking blocks. Switching models is not on the list. A re-render that persists into later requests on the model that minted the `thinking` blocks fails the prefix check, the test for unchanged prior context. A fixed prompt per model can fail it as well.